**`retrieve`, `update` and `delete` on Claude Tag bundle credentials**

On the beta resource `client.beta.organization.claudeTag.bundles.credentials` in the Anthropic TypeScript SDK, `retrieve`, `update` and `delete` send GET, POST and DELETE to /v1/organizations/claude_tag/bundles/{bundle_id}/credentials/{credential_id}. Their first positional argument is `credentialID`, whereas `create` and `list` on the same resource begin with `bundleID`. `retrieve` and `update` return `BetaClaudeTagBundleCredential`, and `delete` returns `BetaClaudeTagDeletedBundleCredential`.

```typescript
await client.beta.organization.claudeTag.bundles.credentials.retrieve(credentialID, { ...params });
await client.beta.organization.claudeTag.bundles.credentials.update(credentialID, { ...params });
await client.beta.organization.claudeTag.bundles.credentials.delete(credentialID, { ...params });
```